Reviewing an intern's peer table, a research director notices one company whose EBITDA margin is higher than its gross margin and wonders whether that can be right. The comps-analysis skill in Anthropic's financial-services repository includes a margin test among its sanity checks for comparable company analyses. Gross margin should exceed EBITDA margin, and EBITDA margin should exceed net margin:

```
Gross margin > EBITDA margin > Net margin
```

The skill describes this ordering as always true by definition. By that test, the intern's row fails, so the director sends it back for the inputs and formulas to be examined. The skill's workflow places sanity checks like this one in its quality control step, alongside verifying formula references.